Some repositories consist of just one plugin yet ship a marketplace file alongside it. To get such a repository into Claude for Government, take the marketplace file out first and then upload what remains to the **Plugins** card as a single plugin. The reason is that a listing entry pointing at the archive's own root is unsupported and yields no plugin. That unsupported entry is one whose source is `./`.